**Stages of the "Enhancing RAG with contextual retrieval" guide**

"Enhancing RAG with contextual retrieval," a Claude Cookbook guide published September 13, 2024, builds a Retrieval Augmented Generation (RAG) system in four stages:

1. A basic RAG pipeline that establishes a performance baseline.
2. Contextual Embeddings, which add relevant context to each chunk before embedding.
3. Contextual BM25, a hybrid search that uses the same chunk-specific context with BM25.
4. Reranking, to improve performance further.